**Is an empty `allowedMcpServers` list the same as leaving the key out in Claude Code? I cleared ours expecting to remove the restriction.**

They behave very differently. The key is unset by default, and in that state the allowlist plays no part: the `deniedMcpServers` denylist and other MCP restrictions determine which servers Claude Code blocks. An empty allowlist is a real allowlist with nothing on it, so when the merged list is empty, every MCP server that users add is blocked.

The word "merged" matters here. For servers users add, entries from user, project, local and managed files combine into one list unless `allowManagedMcpServersOnly` is set. To get back to the default behavior, the key has to be unset, not emptied.